A cloud consultant uses Claude Code on Bedrock to work in a client's AWS account. His laptop already holds credentials for his own account, and cross-account sign-in kept failing. He also found that sending a session to the background reset its permission mode.

Claude Code 2.1.141 fixed both. On Bedrock, `awsCredentialExport` had been skipped when ambient AWS credentials resolved. Since 2.1.141 it always runs when configured, which fixes auth for cross-account access. His own credentials no longer cause the export step to be skipped.

Background agents launched via `/bg` or `←←` preserve the current permission mode instead of reverting to the default. The release also tidies up after him: the daemon automatically retires empty idle background sessions left over from `←` after 5 minutes.